**Q: I'm new to agile tools. In Canopy, is an epic a separate kind of object, and does someone update its progress by hand?**

Neither. According to the Canopy build plan in Anthropic's archived riv2025-long-horizon-coding-agent-demo repository, an epic is a special issue type, and its progress is calculated from its child issues. Issues are linked to an epic from the issue detail view or in bulk. Epics are laid out on a timeline in the roadmap view, each has a color so it can be identified visually, and an epic summary panel shows aggregate stats. Canopy is the JIRA-like project management app that this plan describes.